**Somebody broke write access to our EFS bucket yesterday afternoon. How long do we have, and should we move the workspaces elsewhere meanwhile?**

Leave the workspaces on the bucket and fix it quickly. With Enterprise Frontier Safeguards (EFS, in beta) customer-owned storage, Anthropic retries a write to your bucket when it fails. To keep that data, restore the bucket within about 46 hours of the request and keep every workspace attached to it; otherwise you can lose the data.

The clock runs per request, so yesterday's earliest failed writes expire first. By about 72 hours after a request, Anthropic stops retrying and deletes the data. Nobody can recover it afterward, and it isn't redirected to Anthropic-managed storage.